**Merchant dashboard data without switching dashboards**

Checking refunds, settlements and payouts can mean moving among several tools or dashboards. One listing on the Claude marketplace says that users can reach all of these from a conversation with Claude instead, along with payments, orders, payment links, reconciliation reports, transaction activity and workflows. The connector that makes this claim about merchant dashboard data is Cashfree.